**Don't I need a user profiles beta header to see restrictions and bans on Claude Platform? I added one and got nothing.**

It works the other way around. With `user-profiles-2026-09-04`, or any earlier user profiles beta, in the `anthropic-beta` header, responses leave out both `enforcement_status` and `enforcement_actions`. The same betas make the `enforcement_status[]` filter on the user profile list return a `400`.

Either symptom points to that header. Remove the user profiles beta from it, but keep any other betas the request sends. If you call through an SDK or the CLI, use the non-beta namespace, such as `client.user_profiles` in Python, since some releases of the beta namespace add a user profiles beta on their own.